**`PixelValue` in the Zoom Layers API**

`PixelValue` is the type of every position and size parameter in the Zoom Apps SDK's Layers API. As the Zoom plugin's reference in anthropics/knowledge-work-plugins defines it, three formats are accepted. A string such as `"100px"` means CSS reference pixels. A string such as `"50%"` means a percentage of the container or view. A plain number such as `1280` means raw physical pixels.

```typescript
type PixelValue = `${string}px` | `${string}%` | number;
```